**Q: My app calls the Claude API for customers, and several of them already have their own Claude organization. Is there a way for them to cover the usage they generate in my app?**

Yes, Linked billing does this. It launched in beta on November 17, 2026 and uses the `user-profiles-billing-2026-10-01` beta header. With it, your customers pay for the Claude usage in your app through their own Claude organization.

The customer first links their organization. After that, you choose who pays by setting `billing_policy` on each request to `/v1/messages` or `/v1/chat/completions`. The choice is made per request. Linked billing works for customers whose organization pays Anthropic directly for API usage.